How long does a transcript last after an agent has finished its work? It lasts until you delete it, so removing it is an action for you to take. The reason lies in the resource type: sessions in Claude Managed Agents (beta) are stateful resources. The same terms make Managed Agents ineligible for zero data retention (ZDR), apart from self-hosted Managed Agents under Legacy ZDR.